**Sample competitive teardown prompt for Claude Cowork**

This prompt runs a competitive teardown in Claude Cowork, with Acme and Northwind as the example competitors:

```
Build a competitive teardown of Acme and Northwind against us. Browse their product, docs, changelog, pricing page, and recent reviews, and produce a feature and positioning matrix. Call out where we clearly win, where we're exposed, and everything they shipped last quarter that we haven't answered.
```

It names the rivals, sets what Claude should browse, defines the matrix as the deliverable and requests three callouts. The Product Management plugin is not required for it to work.